**We merge into `develop`, not the default branch, and I don't have `develop` checked out locally. Can ultrareview still diff against it?**

It can. Ultrareview, Claude Code's research-preview cloud code review, compares against the default branch unless you pass another branch name as the base:

```text
/code-review ultra develop
```

This reviews your current branch against `develop`. You don't need to fetch or check out that branch beforehand, since the base doesn't have to exist in your local clone; Claude Code fetches it from `origin`. If you mistype the name, the error message suggests the closest branch name so that you can correct it and rerun the command.